**Responding when a user clicks a button on a Zoom chatbot card**

To answer a button click, a Zoom Team Chat chatbot must know which button was pressed and where to reply. The webhook payload supplies both: `actionItem.value` is compared with a value such as `'approve'`, while `toJid` and `accountId` are passed to `sendChatbotMessage`, the function that sends the bot's response. The Zoom plugin's build-zoom-team-chat-app skill, in Anthropic's knowledge-work-plugins repository, places this logic in the webhook handler's `interactive_message_actions` case.

```javascript
case 'interactive_message_actions': {
  const { actionItem, toJid, accountId } = payload;
  
  if (actionItem.value === 'approve') {
    await sendChatbotMessage(toJid, accountId, {
      body: [{ type: 'message', text: '✅ Approved!' }]
    });
  }
}
```